Claude for the legal industry rests on three building blocks, as Anthropic describes it. The first is MCP connectors, which bring legal work into Claude: the documents, communications and records tied to specific matters. The second is practice-area plugins, which package the tasks that lawyers run most often. The third is customization: because connectors and plugins are both built on open protocols, firms and in-house teams can adapt Claude to match the way they actually practice.